**Activity Feed coverage of refusals and clears**

The Activity Feed treats two events on claude.ai's Security posture page differently. A save that the page refuses over a comment, whether the comment is hidden from the organization or could not be loaded, generates no activity. Clearing an attestation is recorded. That record has a limit: the activity does not indicate that the clear deleted a comment.